Security posture, the claude.ai Organization settings page that compares Claude settings with Anthropic's recommended security controls, has a fixed fallback for controls with no attestation in effect. An attestation is a person's recorded statement about a control. Without one, an automatic control such as `sso_enabled` takes its result from the automatic check of its current value against the recommended value. A manual control such as `oauth_conditional_access`, whose setting Anthropic cannot read, gets the result Not attested (`not_attested`).